Marisol directs a five-person literacy nonprofit. She writes the grant reports, posts the job ads and drafts the newsletter herself, and she wonders whether any AI tool was designed with organizations like hers in mind.

Anthropic released the Claude for Nonprofits plugin on October 26, 2026. It is a set of skills and connectors that Anthropic built together with about 30 nonprofits. The plugin does three kinds of work. It helps a team set up Claude responsibly, using the organization's own context and policies. It supports fundraising from the research stage through reporting. It also takes on the operational work that stretches small teams, in areas such as marketing and hiring. Marisol's grant reports fall under the fundraising support, while her job ads and newsletter belong to the operational side.